# How to delete a vault with curl on the Claude API

These steps remove a vault through the Delete a Vault endpoint of the Claude API's beta API, calling `api.anthropic.com` directly with an Anthropic API key. Claude Platform on AWS and Google Cloud (Anthropic managed) use other URLs and other credentials.

**1. Find the vault's ID.** The endpoint takes one path parameter, the string `vault_id`. Vault IDs start with `vlt_`. Store the ID in a shell variable:

```bash
VAULT_ID=vlt_011CZkZDLs7fYzm1hXNPeRjv
```

**2. Set your key.** The command below reads the API key from `ANTHROPIC_API_KEY` and sends it as a bearer token in the `Authorization` header.

**3. Send the request.** The route is `/v1/vaults/{vault_id}`, and `-X DELETE` sets the HTTP method. The `anthropic-beta` header carries the value `managed-agents-2026-04-01`, and `anthropic-version` carries `2026-10-21`.

```bash
curl https://api.anthropic.com/v1/vaults/$VAULT_ID \
    -X DELETE \
    -H 'anthropic-version: 2026-10-21' \
    -H 'anthropic-beta: managed-agents-2026-04-01' \
    -H "Authorization: Bearer $ANTHROPIC_API_KEY"
```

The `Authorization` header is wrapped in double quotes so that the shell expands the variable, while the two fixed headers use single quotes.

**4. Read the confirmation.** A successful deletion comes back with HTTP status 200 and a JSON body like this one:

```json
{
  "id": "vlt_011CZkZDLs7fYzm1hXNPeRjv",
  "type": "vault_deleted",
  "vault_id": "vlt_011CZkZDLs7fYzm1hXNPeRjv"
}
```

Compare the `vault_id` in the body with the ID that you put in the URL. The `id` field shows the same value but is deprecated.